Between 8 and 15 parallel calls is the typical size of one complete report from Anthropic's business-pulse skill, and Claude is instructed to send them together as one tool-call batch. A failure in one call does not hold up the others, which continue as normal. The connector that failed is named at the foot of the report under the heading "Sources unavailable." This parallelization rule is part of the Small Business plugin in anthropics/knowledge-work-plugins.